Rubyists coming from Claude's Python SDK may look for a stream flag to pass when creating the beta tool runner. The Ruby pattern uses none: the runner is built from the model, token limit, tools and messages alone. Text is read from `Anthropic::Streaming::TextEvent` and partial JSON from `Anthropic::Streaming::InputJsonEvent`, and the method that delivers the streams containing those events is `runner.each_streaming`.

```ruby
# runner comes from client.beta.messages.tool_runner,
# called with model:, max_tokens:, tools: and messages:
runner.each_streaming do |stream|
  stream.each do |event|
    case event
    when Anthropic::Streaming::TextEvent then print event.text
    when Anthropic::Streaming::InputJsonEvent then print event.partial_json
    end
  end
end
```